Zero failures and an empty error list may mean that your AI security server is fine, or that Anthropic couldn't read the counters and showed no error of its own. The reverse mismatch happens as well: DNS and network errors raise **Failures per minute** without ever tripping the circuit breaker that halts enforcement, so **Circuit breaker tripped** can stay blank during a high failure rate. Both behaviors belong to the best-effort endpoint health panel of Inference hooks in Claude Enterprise, and a healthy look there isn't proof of a healthy server.